A parks department scheduler has a reusable workflow that includes an outdated list of facility names in its own file. He wants to swap that one file without rebuilding everything else. The workflow is a skill with several files in Claude Desktop for Claude for Government.

He can edit it in its folder:

1. Go to **Plugins > Skills** (**Customize > Skills** on earlier versions) and open the skill.
2. In the three-dot menu, select the item that starts with **Show in**.
3. Open the highlighted folder, then change or delete the facility list.
4. Return to Claude Desktop, select **View > Reload** (F5 on Windows), and start a new chat.

This leaves the remaining files alone, whereas uploading a multi-file `.skill` or `.zip` would replace the whole skill.